Marcus, an event coordinator, has Claude drafting a venue comparison in a Slack thread and wants his finance colleague Aiko to follow along. Aiko isn't in the channel. Marcus tells Claude to bring her in and waits for the familiar Slack prompt that offers to invite or notify her, but no prompt appears.

Claude Tag, meaning Claude tagged in from Slack, can't add anyone to a channel, and it doesn't decide whether a person it mentions is notified. Slack shows its invite-or-notify prompt only for messages that a user types; the prompt never applies to messages that Claude posts. If Marcus wants Aiko to follow the thread Claude is working in, he has to invite her to the channel himself.